**The replay create request: what goes in and what comes out**

The replay create request restarts a message thread (Claude API beta) after a `thread_not_found` 404. Build it from your own copy of the conversation.

- Include: the full conversation, `system`, `tools` and `"thread": {"type": "create"}`.
- Leave out: any response that stopped with `schema_enforcement_failed`.
- Strip: `cache_control` breakpoints on earlier messages. If you place message breakpoints yourself, keep one on the last block, which holds the request within the limit of 4.

Later turns continue from the `id` of the new response.